**Q: Overstappen.nl plugin for Claude: which tools?**

One. The Overstappen.nl entry in the Claude marketplace has a single item under its Tools heading, named `compare-energy`. That name matches the purpose the listing gives for the plugin, which is helping you compare Dutch energy contracts directly in your chat. Although the listing describes several features, including rate comparisons for electricity and gas, tailored recommendations and interactive comparison widgets, `compare-energy` is the only tool that it names.